**My message thread is getting long. Can I swap the early turns for a summary I write myself?**

Not in place. A Claude API message thread (beta) is append-only, so stored turns can't be replaced. Compacting means opening a new thread that starts from the summary.

Produce the summary in your own code, then put it in `messages` as an ordinary message on a new create request with `"thread": {"type": "create"}`. Include `system` and `tools` again, as on any create request, and continue from the new response's `id`. This route needs no beta header beyond the `message-threads-2026-08-12` header that threads already use, and it works on every model and platform where threads are supported.